**Where the "instructors" group really lives**

A chain of music schools uses Claude Enterprise. A developer writing an internal staff directory wants to show each person's Claude access, and his first draft lets a person have several organization roles and stores groups under each organization.

Both assumptions need correcting. In a Claude Enterprise organization, the kind used for Claude apps such as claude.ai, each member has one organization role, such as primary owner, organization owner, or user. Groups are a separate mechanism that connects members to custom roles. They belong to the parent organization, the top-level organization that holds a company's linked Claude organizations.

His directory should carry a single organization role per member. A group such as "instructors" gets attached to the parent, and it links its members to custom roles.